A platform administrator at a university scripts which plugins are installed for staff, using the Anthropic Python SDK and the CLI. After upgrading, the call named `set` that wrote an installation setting is gone, and he also notices that a beta header he used to see is no longer sent.

Both changes came in version 2.21.0 (2026-12-14), which added plugins and plugin marketplaces outside beta. The beta plugins methods and commands stopped sending the `ce-plugins-2026-09-01` beta header, because the API no longer needed it. In the SDK libraries and the CLI, the beta method and command that write a plugin's installation setting were renamed from `set` to `update`, the name they have outside beta.

He fixes the script by replacing `set` with `update`. The missing header needs no fix.